**Regenerate Organization Webhook Endpoint Signing Secret**

Regenerate Organization Webhook Endpoint Signing Secret is an operation in the Claude API's beta organization Webhooks API. It replaces the signing secret of the organization webhook endpoint named in the path.

```
POST /v1/organizations/webhooks/{webhook_endpoint_id}/regenerate_signing_secret
```

Two conditions apply to this call. The old secret stops working immediately. The new secret is returned only in the response to this request, so that response is the one place where the value can be read.